When choosing between describing a format to Claude in general words and showing Claude an instance of it, showing works better for consistency. A developer who has written an abstract description of the layout and still wants steadier results should supply a sample of the output they want. Anthropic's name for this technique is constraining with examples, and it is recommended because examples are more effective than abstract instructions.